**`ANTHROPIC_DEFAULT_OPUS_MODEL_SUPPORTED_CAPABILITIES`**

`ANTHROPIC_DEFAULT_OPUS_MODEL_SUPPORTED_CAPABILITIES`, along with its Sonnet and Haiku counterparts, declares to Claude Code what a pinned model supports. It matters when you route Claude Code to Google Cloud's Agent Platform through an LLM gateway (a proxy your organization runs in front of the provider) and pin a model ID, for example with `ANTHROPIC_DEFAULT_OPUS_MODEL`, that your Claude Code version doesn't recognize. On such a model, features such as effort levels or extended thinking can stay disabled.